# How to prepare SSH hosts for Claude Desktop v19.28495.1

SSH sessions in Code run Claude Code on a remote host. These steps cover what Claude Desktop v19.28495.1 (2026-12-15) asked of host administrators. Steps 2 to 5 apply to third-party (3P) deployments.

1. **Stage the required programs.** The release bundled Claude Code 2.1.347, and SSH hosts needed that version plus the SSH helper whose version begins with 1934eedc486e. Anyone installing these by hand or serving them from a mirror had to add both before computers updated; otherwise updated computers might not start or reach SSH sessions on those hosts.
2. **Review `sshHostAllowlist`.** SSH sessions left beta and became generally available, with the same defaults. On installs that you manage, they remain off until hosts appear in this list. Taking a host out of the list now also ends its running work within minutes.
3. **Update a custom launcher.** Sessions started through your own launcher on the host began accepting a Claude Code up to ten releases behind the one Desktop requests, with 2.1.341 as the floor. A launcher built from Anthropic's sample needs updating to use this.
4. **Read your `WorktreeRemove` hook.** On installs without the Admin Console, deleting an SSH session began running this hook, once the person confirms, on folders that the host's `WorktreeCreate` hook made. It can delete uncommitted work there and the files of a disk mounted there, so inspect it before computers update.
5. **Warn the endpoint security team.** Also on installs without the Admin Console, Claude Code on Linux SSH hosts and in WSL began writing once to its own process memory, `/proc/self/mem`, at startup. If that gets reported, allow it for Claude Code.